Resources, the application-controlled server primitive of the Model Context Protocol (MCP), are illustrated in specification version 2026-07-28 by two examples: file contents and git history. A Resource is contextual data that the client attaches and manages, and both examples are data or content that give a language model additional context.